Express authorization from Anthropic was the only way to use two of its models under zero data retention, according to the November 9, 2026 release notes; their stated requirement was 30-day data retention. A second condition limited where their thinking blocks could be used: the producing account accepted them, a linked account accepted them, and they did not work in any other account. The models under these two conditions were `claude-fable-5-2` (Claude Fable 5.2) and `claude-mythos-5-2` (Claude Mythos 5.2).